**Q: We have a DSMB on our trial. I've always assumed that means every serious adverse event needs expedited notification. Is that so?**

Not necessarily. The FDA clinical protocol template in Anthropic's clinical-trial-protocol skill notes that studies overseen by a Data and Safety Monitoring Board (DSMB) or another independent oversight body may be required to submit expedited notification, and it gives two possible scopes. One is all serious adverse events (SAEs); the other is only those SAEs thought to be related to the study intervention. The template's examples of other independent oversight bodies are a safety monitoring committee and an independent safety monitor. It does not choose between the two scopes for you.